**Q: What are the steps for analyzing a trend in `/performance-report`, and how much data do I need?**

The performance-report skill in Anthropic's marketing plugin asks for at least 8-12 data points for a meaningful trend. Its process has seven steps:

1. Chart the metric over time.
2. Identify the overall direction: upward, downward, flat or cyclical.
3. Calculate the rate of change to see whether it is accelerating or decelerating.
4. Overlay key events such as campaign launches, product changes and market events.
5. Compare against benchmarks or targets.
6. Look for correlations with other metrics.
7. Form hypotheses about causation and plan tests to validate them.

Causation enters only at the last step, as a hypothesis still to be tested.